**Worked Example: Two Questions About a Lua File**

Suppose a developer has installed the Lua LSP plugin in Claude Code and begins work on a .lua file. Because the plugin is already installed, working with that file is enough to activate the Lua Language Server automatically. The developer then talks to Claude about the code, and the plugin's marketplace listing says Claude draws on the server for three kinds of help: completions, error detection and navigation.

**First question.** The developer wants to see where a function is used before changing its name, and types one of the listing's sample prompts: "Find all references to this function". This matches reference finding, one of the full language server capabilities through which, according to the listing, Claude can understand a Lua codebase. Symbol renaming, which suits the planned name change, belongs to the same set, along with code formatting and syntax validation. The listing adds that over 20 annotations for documentation are supported.

**Second question.** Later, part of the file looks wrong, so the developer uses the listing's other sample prompt: "What's wrong with this Lua code?" This request is about detecting errors. Among the features the plugin offers, diagnostics (reports of problems in the code) and type checking relate most directly to it.

**Features not used here.** Lua LSP also offers go-to-definition, code completion and hover documentation, which this short session did not call for.